Filtering a hillclimb eval report to the `test` split or to a single tag changes the rows shown, and the `% (n/N)` figures stay consistent with those rows. The numbers match because the report calculates each aggregate while rendering, working from per-example data. That data is the map from variant id to repetition results stored on every example in the hillclimb state schema (v2), addressed as `examples[].results`.